Two parties sometimes get the same table from a restaurant waitlist app, so its developer wants several separate looks at each fix and is about to create agents named Reviewer A, Reviewer B and Reviewer C.

One reviewer definition is enough in Claude Managed Agents (beta). The lead's roster, its `subagents.predefined_agents` list, includes `reviewer.id` once, and one rostered agent can be spawned many times. Every spawn runs in its own thread with a fresh context window, so the passes are independent.

The lead chooses whom to spawn from each roster entry's name and description, which makes the description the place to advertise this use. In the Python SDK:

```python
description="Read-only reviewer for race conditions, deadlocks, lost updates, and retry/idempotency bugs. Give it the changed file paths and the invariants that must hold; it reports findings with file:line evidence. Spawn several on the same change for independent reviews."
```

The lead's `system` prompt then states how many, for example three.